An agent that syncs a recruiting pipeline into Notion also reads résumés sent in by strangers. Its developer worries that a planted instruction could make a script send the Notion key to some other site.

In Claude Managed Agents, an `environment_variable` credential stored in a vault (the credential store) appears in the sandbox only as a placeholder. The `networking` field inside the credential's `auth` object decides which outbound hosts get the real secret in its place:

```json
"networking": {
  "type": "limited",
  "allowed_hosts": ["api.notion.com"]
}
```

With this setting, substitution happens only on requests to `api.notion.com`. Limiting is strongly recommended, since it prevents the key from ever being sent to unauthorized hosts. The alternative, `{"type": "unrestricted"}`, exists for cases where the domains can't be enumerated in advance. The recruiting agent talks to one known host, so `limited` fits. These credentials need Anthropic-managed egress and aren't supported on self-hosted sandboxes.